**Brand new to this: who signs a workload authorization grant, and what is Keycloak's job?**

*I was handed admin rights and told to "hook up the agents."*

The self-hosted Claude Managed Agents deployment does the signing. Keycloak, an open-source identity and access management server, sits on the receiving side: you configure a realm as the authorization server that accepts those grants.

Know one gap before you open the console. Keycloak doesn't check `typ`, `agent_id`, or `resource` in a grant. The setup compensates with a required `platform` claim for `typ`, one user per agent for `agent_id`, and a realm limited to one deployment and one MCP server for `resource`. Complete every step, and leave each default alone unless a step changes it.